**Q: My script reads `hosts` from the top level of a Claude Tag Bundle Domain and compares `action` to the string "allow". A colleague says both are wrong. Are they?**

Your colleague is right, going by the example response of the Claude API's beta Get Bundle Domain endpoint, which returns one network rule of a Bundle. There, `hosts` sits inside the `match` object, next to `condition`, `methods`, `path_patterns` and `ports`. And `action` is an object with a `type` field, not a bare string:

```json
"action": {
  "type": "allow"
}
```

Read the host list from `match.hosts`, and compare `action.type` with `"allow"`.